**Decision Guide: Does the Lifesight Connector for Claude Fit Your Team?**

Lifesight, listed in the Claude marketplace on claude.com, presents itself as an agentic marketing measurement platform. It says that it brings together Marketing Mix Modeling (MMM) and Causal Attribution to measure incremental marketing ROI, forecast outcomes and optimize budgets. Three questions help a team judge whether its connector for Claude is usable.

**Do you already have a Lifesight account?** If not, the connector cannot be used yet, because an existing account is required.

**Can you reach a populated workspace?** Access to one is also a requirement. Beyond that, the insights on offer depend on your models, your experiments and the data sources you have connected.

**Are your questions ones that the connector covers?** It links Claude to your workspace so that you can ask, in natural language, about the following topics. The measurement and reporting tools whose names match each topic appear beside it.

- Channel contributions and models: `compare_channel_measurements`, `get_mmm_report`, `list_mmm_models`
- Saturation: `get_channel_saturation_curves`
- Causal attribution: `get_attribution_report`
- Geo experiments: `get_geo_experiments`
- Creative and tactic spend: `get_creative_performance`
- Data-source health: `get_data_source_health`
- Spend anomalies: `detect_spend_anomalies`

Saved plans are a further topic that you can explore in the same way.

A team that answers yes to all three questions meets the stated requirements and has questions within the connector's scope.